**Lecture notes: the creator of a resource, and why it matters**

With single sign-on, a self-hosted Claude Managed Agents server identifies callers by tokens from an OpenID Connect identity provider and records who created each resource. That record decides what most callers can see.

**Visibility follows creation.** Callers with the `developer` or `user` role have the same reach. Among agents, skills, sessions, vaults, and memory stores, they view and modify only their own creations. Environments work differently: both roles can list them, read them, and run sessions in them, while creating, changing, or deleting an environment, or creating its keys, is reserved for `admin` and the server API key. Those two see and change everything.

**Someone else's resource looks nonexistent.** It is left out of lists, and asking for its ID yields the response an unknown ID would yield. Anything made with the server API key before single sign-on was enabled falls in this category. A `developer` or `user` cannot share a resource with a colleague or a group either.

**Two settings feed the record.** The issuer entry's `name`, such as `okta`, is stored as part of the creator and also labels log lines. Leave it alone after people have created resources. Its neighbors do different work: `issuer_url` must equal the token's `iss`, and `audiences` lists the allowed `aud` values.

The second setting concerns the person. Microsoft Entra ID issues a different `sub` for the same person in each client application, so the default would count one human as several creators. Add this to the issuer entry:

```yaml
subject_claim: oid
```

Entra ID has one more related field, `groups_claim: roles`, which makes the server read app roles assigned to people instead of groups.